**Should my research lead hand off fact-checking and the final write-up too? And does it still need web tools?**

Keep both jobs on the lead, and give it the web tools. In the Claude Managed Agents (beta) research pattern, a `claude-opus-5-6` lead delegates reading to a cheaper worker but does verification and the final synthesis itself. It spawns a copy of itself only for a sub-analysis that needs its full capability. Verifying sources means looking at them, so the lead's own toolset enables `web_fetch` and `web_search`. In Python:

```python
tools=[{"type": "agent_toolset_20260401",
        "default_config": {"permission_policy": {"type": "auto"}},
        "configs": [{"name": n, "enabled": True}
                    for n in ("web_fetch", "web_search")]}]
```

State the split in the lead's `system` prompt: "Keep verification and the final synthesis for yourself; spawn a copy of yourself only for a sub-analysis that needs your full capability."